A community theater's volunteer programmer wants Claude to draft a full three-act play in one go and plans to raise the output limit far beyond 20,000 tokens in a plain Python call that waits for the whole reply.

The Anthropic Python SDK draws a line there. A request with `max_tokens`, the cap on generated output, above approximately 21k has to use streaming, which delivers the reply as a series of events through `client.messages.stream(...)`. A non-streaming call must keep the value below that mark:

```python
response = client.messages.create(
    model="claude-opus-5-6",
    max_tokens=20000,
    messages=[{"role": "user", "content": prompt}],
)
```

The programmer therefore has two routes: stay at something like `max_tokens=20000` without streaming, or switch to streaming for a higher limit. On the streaming route, the reason generation ended arrives as `stop_reason` in the `message_delta` event.